Retry logic that resends any request ending in a 503 goes wrong in one case of the Claude Plugins API (Claude Enterprise only). Create Plugin, `POST /v1/organizations/plugins`, can answer 503 after it has already saved the Plugin and its version, which claude.ai cannot use yet. A second create would only fail with `plugin_name_taken`. The way forward is to take the IDs from `details` and create a version on the saved Plugin, since that completes it. This case is marked by the `error_code` `registration_pending`.